**Creating a scheduled task by describing it in a local Desktop session**

Any local Claude Code Desktop session can be used to create a scheduled task: the user simply describes what they want. Asking "set up a daily code review that runs every morning at 9am" produces a recurring task. Asking "remind me at 3pm tomorrow to check the deploy" produces a one-time task, which disables itself once it has fired.